A reviewer who reports `no_violation`, later changes their mind, and uploads a new file saying `violation` may be too late. In Enterprise Frontier Safeguards (beta), Anthropic counts the first valid response file that it reads and then closes the investigation request. A file written after that point is ignored, and the upload doesn't bring the request back. The rule behind this is that a closed Safety Case, one whose `status.type` is `closed`, doesn't reopen.